MCP Server implementations for the Model Context Protocol (MCP) can be created by anyone. An MCP Server wraps an outside service and offers pre-built tools that Claude can use. Service providers often build official implementations for their own products. As a hypothetical example, AWS might release an official MCP Server containing tools for its various services.